Petra maintains a status panel for a support team's Python assistant. When Claude starts a helper that keeps working behind the scenes, she wants to list the job and point to the place its output goes.

A background launch of Claude Code's `Agent` tool returns `status: "async_launched"`, which the Python Agent SDK exposes in `UserMessage.tool_use_result`. `agentId` identifies the launched agent, `description` and `prompt` say what it is doing, and `isAsync` is `True` on background launches. `outputFile` is the path to the task output file, and `canReadOutputFile` says whether that file can be read directly.

`resolvedModel` is the model in use at the backgrounding transition. `modelsUsed` lists the models used before backgrounding, in order, with consecutive repeats collapsed, and is set only when the model was swapped mid-run. `modelsUsed` and this meaning of `resolvedModel` require Claude Code v2.1.212 or later.